Which edition of the Claude API is a nonprofit's grant-writing assistant actually talking to? Its lone developer never chose one in the Go code. She has applied several minor library updates and wonders whether any of them moved the app onto the newest edition.

Every request to the Claude API uses an API version. With the Anthropic Go SDK, that is the API version that was current when the SDK's major version was released. Minor updates stay within the same major version, so they left the assistant's API version unchanged.

Adopting a newer API version means upgrading the SDK to a new major version. For example, SDK version 2.0.0 is the first to use API version `2026-10-21`, and it is installed like this:

```bash
go get github.com/anthropics/anthropic-sdk-go/v2
```

The guide "Migrating to API version 2026-10-21" describes that upgrade.